**Q: So I've got this form that's basically flat, with nothing clickable or typeable in it. What does the pdf skill in the research-agent demo tell Claude to do with something like that?**

When a PDF has no fillable form fields, FORMS.md in that skill (anthropics/claude-agent-sdk-demos) has Claude determine visually where the data belongs and add it as text annotations. It lists four steps, to be followed exactly, and says all of them must be performed for the form to be completed accurately:

1. Convert the PDF to PNG images and determine field bounding boxes.
2. Create a JSON file with field information, plus validation images showing the bounding boxes.
3. Validate the bounding boxes.
4. Use the bounding boxes to fill in the form.